Tracking which window and which canvas belong to each remote participant takes two maps in the Zoom plugin's Windows example for the Zoom Video SDK Canvas API (`anthropics/knowledge-work-plugins`). Given an `IZoomVideoSDKUser*`, the first returns the user's `HWND` window handle and the second returns the user's `IZoomVideoSDKCanvas*`:

```cpp
std::map<IZoomVideoSDKUser*, HWND> m_userWindows;
std::map<IZoomVideoSDKUser*, IZoomVideoSDKCanvas*> m_userCanvases;
```

Self video has its own pair of fields, an `HWND` named `m_selfVideoWindow` and an `IZoomVideoSDKCanvas*` named `m_selfCanvas`. All four are private members of `VideoCanvasManager`.